**Which usage reporting API should I pick for Claude Platform on AWS?**

Pick the Usage and Cost Analytics API. On Claude Platform on AWS, it is the one to use in place of the Usage and Cost API, the legacy interface behind `/v1/organizations/usage_report/messages` and `/v1/organizations/cost_report`. If you come across examples that call those two paths, don't base your AWS reporting on them. The Usage and Cost Analytics API is in beta, and it reports both usage and cost with more grouping and filtering dimensions than the legacy API provides. It is also the recommended choice for new integrations in general.